A wiki page titled "Claude limits" is the capacity-planning reference at a translation agency that runs a separate workspace for each large project. An administrator types the numbers in by hand, and nobody trusts them after a few weeks. Before launching a big subtitle job, the scheduling script's author wants the configured values rather than a stale copy.

The Rate Limits API, released on April 24, 2026, provides them. It allows administrators to programmatically query the rate limits configured for their organization and for its workspaces.

Because the API is for administrators, the agency's admin is the one to set up the query. A scheduled job can look up the organization's limits and each workspace's limits, then write them wherever the scheduler and the wiki read from, replacing the manual copying.